**My Claude export gave me one tiny file named manifest.json. Where are my chats?**

That small file points to them. When a Claude data export downloads only `manifest.json`, open the file and you'll find the links to your data inside.

Follow two rules as you work through those links. Stay signed in to the same Claude account that the export belongs to, and open a single link at a time, letting its file finish downloading before you start the next one. If the manifest lists three links, for example, wait for the first download to complete before opening the second.